Technical writer Joel has a review procedure with three parts: short instructions, a long style guide and a checker script. He assumes he must paste all of it into one file for an agent to use it. He doesn't have to. A repository skill in Claude Managed Agents (beta `managed-agents-2026-04-01`) is a directory, and it can hold reference files and scripts next to its `SKILL.md`. The `cookbook-audit` skill shows the pattern:

```
.claude/skills/cookbook-audit/SKILL.md
.claude/skills/cookbook-audit/style_guide.md
.claude/skills/cookbook-audit/validate_notebook.py
```

`SKILL.md` carries the frontmatter and instructions, `style_guide.md` is a reference file that the instructions point at, and `validate_notebook.py` is a script that the instructions run. Joel arranges his three parts the same way under the repository's root `.claude/skills/` and mounts the GitHub repository in a session on an Anthropic-hosted `anthropic_cloud` environment, the only type where repository skills are discovered.